**`claude_code.at_mention`: when it fires**

`claude_code.at_mention` is an event in Claude Code's OpenTelemetry (OTel) export. Claude Code logs it when it resolves an `@`-mention in a prompt. Coverage is incomplete, because some mentions leave through an early-exit path and return before anything is logged. Examples of these paths are a permission denial, a file that is oversized, a PDF reference attachment, and a failure to list a directory. A count of `claude_code.at_mention` events therefore does not equal the number of mentions that users typed.